Among the dozens of small icons in an aquarium controller's dashboard, an agent often clicks the neighbor of the one it was told to press. The developer's request builder adds the screen capture to the message and then appends the instruction.

Swapping those two lines is worth trying first. With Claude's computer use tool, which gives a model such as Claude Opus 5.5 screenshot, mouse and keyboard control of a desktop, the order inside a user turn's `content` array matters. The instruction text belongs before the screenshot image. Supplying the description of the target before the image is processed improves click accuracy.

So the user turn should hold the text "Click the heater icon for tank 4" as its first block and the `image` block with the screenshot as its second. The wording and the picture stay the same, and only their positions in the array change.